**The same request, different results in a channel and a DM**

Hannah, an account executive, uses a calendar connector (a link between Claude and an outside service) on claude.ai. In a one-to-one Slack DM, Claude can use it. In her team's channel, Claude says it has no access to that service.

Where a person messages Claude in Slack determines which connectors apply. A one-to-one DM runs on the person's own claude.ai account and uses that account's connectors. A Claude Tag channel session uses the connections an admin attached to the channel. Claude can also use someone's personal connectors in a channel, for that person's own tasks, after they allow it.

Hannah can ask her admin to add a connection for the service to the channel. For her own tasks she can instead allow Claude to use her personal connectors there, or keep that work in the DM.